**An old instruction may be silencing the agent**

Some earlier models reported frequently while working, so prompts acquired lines telling them to save findings for the end. Carried over to Claude Fable 5.1, such lines suppress narration and should be deleted before anything is added, once you have verified that the client requests updates via `thinking.display`. For pair programming and similar work that still needs more text, state in the system prompt when to write to the user and what to include: an opening one-line plan, brief notes along the way, and a self-contained recap of findings, actions, and next steps. That addition is a progress-update instruction.